An open-source experiment on GitHub attracted an unexpected audience in early 2023. Anton Osika had made it over a weekend to help developers work faster with AI, yet when it went viral its users turned out not to be those developers. Within a few days Osika concluded that "the world is not going into a future where just us engineers look at code to build software" and that it would be "a completely new type of interface." He and Fabian Hedin then sketched the plan for Lovable, the app-building company they co-founded and Osika leads as CEO.